**An approval callback that fires during streaming**

If your approval callback, `confirm`, is invoked while Claude's response is still arriving, the tool runner has early start on. That timing is expected in the beta browser and computer toolsets of Anthropic's Python and TypeScript SDKs. No call runs ahead of its checks: the SDK consults the URL policy, the file policy and `confirm` first, exactly as it does when calls wait for the response to end. The setting behind the earlier timing is `run_tools_eagerly=True` in Python or `runToolsEagerly: true` in TypeScript, passed along with `stream`.